**Q: What kinds of triggering situations should a Claude Code plugin agent's scenarios cover?**

The triggering guide in the agent-development skill of Anthropic's plugin-dev plugin advises aiming for 2-4 scenarios that span four trigger types. An explicit request is when the user directly asks for what the agent does, such as asking for a security review of recent code. Proactive triggering is when the assistant invokes the agent without an explicit ask, after relevant work. An implicit request is when the user implies a need without naming the agent. The fourth type, tool-usage pattern, covers cases where the agent should follow a particular tool-use pattern.